A data engineer's routine in Claude Code depends on the advisor tool, which is deprecated. After it turned off, he tried adding a variable to the repository's project settings so his whole team could keep it, and nothing changed.

The variable he needs is `CLAUDE_CODE_ENABLE_DEPRECATED_ADVISOR`, but placement matters. Set to `1`, it lets a user keep using the deprecated advisor tool after it turns off. Claude Code reads it from the shell, user settings, or managed settings, and ignores it in project and local settings, which is why his attempt failed. It also requires Claude Code v2.1.353 or later.

For himself, he moves it to `~/.claude/settings.json`:

```json
{
  "env": {
    "CLAUDE_CODE_ENABLE_DEPRECATED_ADVISOR": "1"
  }
}
```

To cover the whole team, an administrator can deliver it through managed settings.